**Giving users of old clients a useful failure message**

Yuki rewrote her podcast-archive server for the newest Model Context Protocol (MCP) style and dropped the older one. Listeners with older apps now write in to say they see a failure with no explanation.

Those apps are legacy clients (`2025-11-25` and earlier), which begin with an `initialize` request. Her server supports only modern versions, which use per-request metadata (`2026-07-28` and later). The MCP specification says such a server SHOULD name the protocol versions it supports in any error it returns to an `initialize` request, on any transport.

Legacy clients have no fall-forward mechanism, so they cannot move up to a modern version. The error message may be the only diagnostic they can show their users. Yuki edits her reply to `initialize`, on both stdio and HTTP, so that its message names `2026-07-28` as the supported version.